**Costs rose for a search agent after the model change**

A higher bill for an agent equipped with search or document tools may trace back to how much the model reads. Compared with Claude Opus 5.5, Claude Opus 5.6 might consult more material, occasionally beyond what the job calls for. The habit responds to prompting. An instruction that keeps research focused, introduced at the start of new conversations rather than inserted into existing ones, is the recommended adjustment.